A brewery's ingredient-ordering assistant splits a large purchasing review among background workers, and one of them asks the head brewer a question. She opens it after lunch, but by then that worker is gone. The developer wants to know whether her answer can still be delivered.

It cannot. The workers are threads of a workflow run, part of dynamic workflows in Claude Managed Agents (beta). The server archives these threads itself, at the run's end or earlier. If a thread is still running or still waiting on the client at that moment, the server stops it first and then archives it, leaving it with status `terminated`. A call from that thread that was still waiting for the client's answer is void.

The app should withdraw the brewer's open question once `session.thread_status_terminated` for that thread shows up on the primary stream.